**I've been clicking around the Organizations page in Claude for Government for ten minutes, trying to find where I assign people to an org. Am I missing a button?**

There's no such button on that page. In Claude for Government, the tenant Organizations page doesn't control which organization a user joins. That's decided by routing rules, which a tenant administrator sets on the Identity and access page.

A routing rule places the right people in an organization when they sign in or are provisioned, and it can also move people who are already in a different organization. Use the Organizations page for listing, opening and adding organizations, and go to Identity and access for deciding who ends up where.